Claude Opus 4.7 matched Claude Opus 4.6 in price but differed from it in other ways that affect an upgrade. Launched on April 16, 2026 as Anthropic's most capable model at that time for complex reasoning and agentic coding, it cost the same $5 / $25 USD per MTok (million tokens). It included an updated tokenizer and API breaking changes relative to Opus 4.6, so the migration guides should be read before upgrading.